On Monday a developer benchmarks two versions of a recipe assistant built on the Claude API, and the version that ran second looks cheaper and faster. On Tuesday she swaps the order and the winner flips.

The likely cause is caching. If one eval variant runs with a warm cache, reading many input tokens from it, while the other runs cold, the cost and latency differences are partly an artifact of run order. They say less about the variants than they appear to.

Cache hit rate has to be comparable across the variants being compared. To check, record input, output, cache-read and cache-write tokens for each row from the `usage` block of the API response, then work out the share of tokens that each variant read from cache. Any comparison where that cache-read share differs materially should be flagged in the results.